With the admin terminal closed, the developer of a comic-book translation tool assumes that everything is back to normal. Closing it undid only part of her `ant` CLI admin setup.

That setup changed two kinds of state. Running `unset ANTHROPIC_API_KEY` and exporting `ANTHROPIC_AUTH_TOKEN` affected only that shell, so closing it reversed them. Had she kept the shell, she'd unset `ANTHROPIC_AUTH_TOKEN` and set `ANTHROPIC_API_KEY` again if she uses it.

The active profile, the stored sign-in used by commands that name no profile, is shared across shells. `ant auth login --profile admin --admin` made `admin` active, so clients in her other shells that use the active profile, such as `ant` itself, can run as an admin until she switches back. Her earlier profile was `default`:

```bash
ant profile activate default
```